**Q: `client.beta.messages.thread` doesn't exist in my install. Which SDK version do I need?**

The helper for message threads, the beta Claude Messages API feature that keeps a conversation on the server briefly, ships in these releases and later ones:

| SDK | Minimum release |
| --- | --- |
| Python `anthropic` | 2.2.0 |
| TypeScript `@anthropic-ai/sdk` | 1.2.0 |
| Go `github.com/anthropics/anthropic-sdk-go/v2` | v2.2.0 |
| Java | 3.2.0 |
| C# `Anthropic` | 13.2.0 |
| PHP | 1.2.0 |
| Ruby | 2.2.0 |

These minimums also apply to the `thread` request parameter and to the tool runner's `thread` option, so an older release of these SDKs lacks all three. The Rust SDK offers the `thread` parameter without a helper.